**One of my subagents is doing something odd and I'd love to watch just that one, or at least read back what it did. Is there a way in the Python SDK?**

Yes, both are possible. In a Claude Managed Agents multiagent session (beta), each agent runs in a thread with its own event stream, and you can list or stream that thread's events separately:

```python
# List the thread's events
client.beta.sessions.threads.events.list(thread_id, session_id=session_id)

# Stream the thread's events
client.beta.sessions.threads.events.stream(thread_id, session_id=session_id)
```

The HTTP equivalents are `GET /v1/sessions/{sid}/threads/{tid}/events` for listing and `GET /v1/sessions/{sid}/threads/{tid}/stream` for streaming. Both need the session ID and the thread ID. If you don't have the thread ID yet, `client.beta.sessions.threads.list(session_id)` lists the session's threads.